When a request fails, a supply-chain forecasting assistant retries on the previous model. Its developer wonders what happens to the reasoning built up so far when a conversation steps back from Claude Fable 5.2 to Claude Fable 5.

The older model continues without it. Claude Fable 5 can't read Claude Fable 5.2's `thinking` blocks, so after a router or fallback switch the API drops them. The request succeeds, and the dropped input tokens aren't billed. With the `thinking-binding-controls-2026-08-01` beta header, `input_transformations` lists each dropped block with `reason: "model_binding_mismatch"`. The Mythos pair behaves alike: Claude Mythos 5 can't read Claude Mythos 5.2's blocks, the API drops them, and the request still succeeds. Since no error appears, design the retry path expecting the older model to lack that reasoning.